**Q: Frivolous demand letter. Under `/demand-received`, can we simply bin it and do nothing?**

Not quite. The `/demand-received` skill in Anthropic's claude-for-legal litigation-legal plugin names this route Option D, ignore + preserve, and the second half of the name carries an obligation. It fits when the demand is frivolous or when its deadline creates no legal prejudice. The skill lists two cautions: silence can be used against the recipient in some contexts, with account stated given as the example, and a legal hold is still required. So the next step is to issue the hold if one is not already in place, log the demand, and move on. The command for the hold is:

```
/legal-hold --issue
```